**I've used plenty of experimentation tooling, and I'm assuming the Wingify plugin for Claude covers the whole life of a feature flag, from creating it through deleting it. Correct?**

Yes. The Wingify plugin for Claude has seven tools for feature flags themselves, each with the prefix `fe_`. Creation is handled by `fe_create_feature_flag_tool` and `fe_create_feature_flag_with_defaults_tool`. You read a single flag with `fe_get_feature_flag_tool` and list flags with `fe_list_feature_flags_tool`. Changes go through `fe_update_feature_flag_tool`, toggling goes through `fe_toggle_feature_flag_tool`, and removal uses `fe_delete_feature_flag_tool`. Feature flag rules have a separate set of `fe_` tools in the same plugin.